A memory cleanup note is a short prompt addition for the Claude API memory tool, which lets Claude save files under `/memories` for later conversations. It asks for current, coherent, organized content, permits renaming or deleting files that no longer matter, and discourages needless new files. Add it only when Claude leaves the directory cluttered, because the tool description already asks for organization.

```text
Note: when editing your memory folder, always try to keep its content up-to-date, coherent and organized. You can rename or delete files that are no longer relevant. Do not create new files unless necessary.
```